**Q: I came across the ServiceNow SDK plugin in the Claude marketplace, and I assumed it only generates brand-new apps. My team mostly maintains things we already have, including workflows. Is it just for new builds?**

No, its stated scope is wider than new builds. According to its Claude marketplace listing, the ServiceNow SDK plugin helps developers build, extend, and manage ServiceNow applications, workflows, and agents using the ServiceNow SDK. Building is one of three activities named there, alongside extending and managing, and applications are one of three kinds of things, alongside workflows and agents. The listing also names editing and deploying ServiceNow applications with the Fluent SDK, in addition to creating them.